**Q: Ran `/heapdump` in Claude Code. Where did the output go?**

Look in `~/Desktop`. If that folder doesn't exist on your machine, Claude Code writes to your home directory instead. The `/heapdump` command creates two files, both named after the session ID:

- `<session-id>.heapsnapshot` is a JavaScript heap snapshot.
- `<session-id>-diagnostics.json` is a memory breakdown.

Handle them differently. The `.heapsnapshot` file must not be shared or attached to a public issue, since it includes names from your data such as file names, and it also contains your full conversation and credentials if you added `--with-text` or ran a version earlier than v2.1.359. The `-diagnostics.json` file carries no conversation content or credentials, so it's the one to attach to a report.